**Q: My riskiest hypothesis won't be tested until year three, and I've been doing easier side experiments in the meantime. Would the Bio-Research plugin's risk skill object?**

It would, on both counts. The Risk Assessment and Assumption Analysis skill in Anthropic's Bio-Research plugin holds that a project is problematic if it has a high-risk assumption that won't read out for more than 2 years. It adds that a project needing multiple miracles to succeed should be avoided or refined. Your side experiments match a human tendency the skill describes: staying in a safe local space, working laterally and postponing the existential risks, which it compares to an ostrich burying its head in the sand. The skill's stated aim is to help users face risk head-on.